Reporting a finished background deploy takes an event type, the call's ID, the output and a failure flag. The output travels as a list of content blocks, so a Python async tools client for Claude Managed Agents (beta) wraps its text like this:

```python
client.beta.sessions.events.send(
    session_id,
    events=[
        {
            "type": "user.custom_tool_result",
            "custom_tool_use_id": call_id,
            "content": [{"type": "text", "text": "Deployed to staging."}],
            "is_error": False,
        },
    ],
)
```

The keys `type`, `custom_tool_use_id`, `content` and `is_error` together form a `user.custom_tool_result` event.